**Parsing code that expects a sentence before the pause**

A handler that takes the first block of a response and assumes it is a remark such as "the tests are running" rests on something the Claude Messages API doesn't promise. With async tools, where slow calls are answered with `status: "running"` and finished later, Claude's words ahead of a pause don't always arrive as a `text` block. Write the handler so that it still works when none is present. The pause in question is Claude's call to the `wait` tool.